Take a Claude Managed Agents (beta) session in which one thread runs from second 0 to second 100 and another runs from second 50 to second 150. Adding each thread's own active time gives 200 seconds, while counting the overlap once gives 150. The first method is how `stats.active_seconds` works. The second is how `usage.active_seconds` works, and runtime cost is priced on that second figure, not on the one in `stats`.